**Request first, answer second: recording a tool run for Claude**

Claude asked for a calculation, the application's own code performed it, and the conversation history now has to show both halves in order. In Anthropic's Python example of client-side tool use on the Claude API, the request half is an assistant message whose `content` is the content of Claude's response. The answer half follows under the `user` role, with the output converted to a string and labeled with the `id` taken from Claude's `tool_use` block. That labeled answer is a `tool_result` block, and the label goes in `tool_use_id`.

```python
tool_use = response_message.content[-1]

messages.append({"role": "assistant", "content": response_message.content})
messages.append(
    {
        "role": "user",
        "content": [
            {"type": "tool_result", "tool_use_id": tool_use.id, "content": f"{result}"}
        ],
    }
)
```